**Q: How does a SMART on FHIR app find a server's login and token URLs?**

It asks the discovery endpoint. The `smart-auth.md` reference in the `fhir-developer` skill of Anthropic's experimental Claude for Healthcare plugin says servers MUST publish their authorization configuration at `GET /.well-known/smart-configuration`. The JSON response gives the two URLs, the ways a client can authenticate at the token endpoint, the supported scopes and the server's capabilities. The reference's sample response looks like this:

```json
{
  "authorization_endpoint": "https://auth.example.org/authorize",
  "token_endpoint": "https://auth.example.org/token",
  "token_endpoint_auth_methods_supported": ["client_secret_basic", "private_key_jwt"],
  "scopes_supported": ["openid", "fhirUser", "launch", "launch/patient",
                       "patient/*.rs", "user/*.cruds", "offline_access"],
  "capabilities": ["launch-ehr", "launch-standalone", "client-public",
                   "client-confidential-symmetric", "permission-v2", "sso-openid-connect"]
}
```

Read `authorization_endpoint` for the authorization URL and `token_endpoint` for the URL that issues tokens.